**I had some code highlighted when I started typing an unrelated question to Claude Code in VS Code. Can I leave that highlighted text out of just this message? And if I do, is selection sharing off for good?**

Yes to the first, no to the second. The prompt box in the Claude Code VS Code extension shows a count of the lines you have selected, with an **X** next to it. Clicking that **X** drops the current selection from your message. It affects only that one selection: when you highlight different text, the selected line count shows up again. Turning off automatic sending altogether is done with a separate VS Code setting, Attach Selection, which requires Claude Code v2.1.300 or later.